NetSuite SuiteSkills is a plugin listed in the Claude marketplace, on the page claude.com/marketplace/plugins/netsuite-suiteskills. Its listing describes it in one line: "NetSuite skills for insights and workflows across your business." The page carries an "Add to Claude" link and a "What's included" list naming the plugin's skills, which cover customers and sales, finance, onboarding, operations and workforce tasks.